The map from the /where-things-live skill in Claude for Nonprofits tells Claude where a record is kept, and nothing more. Opening the record takes a connector, so each tool on the map should be connected in Claude Cowork wherever a connector is available. When the user isn't sure where a record is kept, the right move is to say so. Claude offers to look in the connected tools, and the user can come back and update the map after finding the record.